**Progress updates under `"summarized"` and `"titles"`**

`"summarized"` and `"titles"` are values of the Claude API's thinking `display` setting, and each treats progress updates differently. Progress updates (beta) are notes that supported models such as `claude-opus-5-6` write in `thinking` blocks before tool calls. With `display: "summarized"`, updates have text, but nothing tells them apart from reasoning blocks. With `display: "titles"`, an update block has at most one thinking title.